**Q: I'd like a data file to be sitting in the filesystem when my Claude Managed Agents session starts. I was going to give it the path `data.csv`. Is that about right?**

Nearly, but `mount_path` must be an absolute path, so use `/data.csv` rather than `data.csv`. Mounting takes two calls in the TypeScript SDK: upload the file, then list it under `resources` when you create the session.

```ts
const uploaded = await client.beta.files.upload({ file })
const session = await client.beta.sessions.create({
  /* ... */
  resources: [{ type: 'file', file_id: uploaded.id, mount_path: '/data.csv' }],
})
```

The resource entry has `type: 'file'`, the ID returned by the upload, and the mount location. Creating the session makes a session-scoped copy of the file, so the mounted resource carries a different `file_id` from `uploaded.id`.